After a failed Claude API response, the Anthropic Ruby SDK has two questions to settle. The first is whether to try again: normally the status code answers it, but a response can override the status with a `true` or `false` value in the `x-should-retry` header. The second is how long to hold off before the next attempt. The SDK waits for the time stated in the `retry-after` header, and otherwise it spaces attempts with a short exponential backoff.